**Strict tool use and richer `description` values**

Strict tool use is a Claude API feature, turned on with `"strict": true` in a tool definition, that makes each completed call match the tool's `input_schema` (the JSON Schema of its parameters). It works alongside the `description` text. An invalid call usually signals that Claude lacked enough information to use the tool, so expand those descriptions during development.

```json
{
  "name": "get_stock_price",
  "description": "Retrieves the current stock price for a given ticker symbol. It should be used when the user asks about the current or most recent price of a specific stock.",
  "strict": true,
  "input_schema": {
    "type": "object",
    "properties": { "ticker": { "type": "string" } },
    "required": ["ticker"],
    "additionalProperties": false
  }
}
```